Storing an OAuth token for an MCP server in a Claude Managed Agents (beta) vault means recording which server it is for, the token itself and when it expires. Those values go in `mcp_server_url` (for example `https://mcp.notion.com/mcp`), `access_token` and `expires_at` (a timestamp like `2026-04-02T14:00:00Z`), all inside an `auth` object. An optional `refresh` block can join them there, and a `display_name` sits beside `auth`. The object's `type` is `"mcp_oauth"`.